**`user_profile_already_linked`**

`user_profile_already_linked` is a Claude Platform OAuth (beta) error that signals a conflicting link. On the redirect to your app, it has two possible meanings: the customer's Claude organization is already linked to your app through a different user profile, or the user profile is already linked to your app through a different organization. The token endpoint, `https://auth.claude.com/v1/oauth/token`, returns the same error when the profile or the organization was linked another way after the approval but before the code exchange.